**Legacy ZDR org on Claude Models on Google Cloud (Anthropic managed). Anything to know before pointing EFS at our own bucket?**

There are two things. First, speak with your Anthropic account team before you select the Cloud Storage bucket in the Claude Console or attach it with the Admin API. For an organization using Legacy Zero Data Retention (ZDR) on this platform, Sealed Safety Data might go to Anthropic-managed storage at first, not to your bucket.

Second, when you work in the Claude Console, use a new workspace. Select the **Enterprise Frontier Safeguards** card and your bucket while you create it. Enterprise Frontier Safeguards (EFS) is in beta, and its customer-owned storage option keeps a workspace's Sealed Safety Data in a bucket in your own cloud account.